# How to Start a Deposition Outline with the deposition-prep Skill

The deposition-prep skill belongs to the litigation-legal plugin in Anthropic's claude-for-legal repository. It gives Claude instructions for building a deposition outline, and several steps come before any topic is drafted.

**Load the case frame.** The skill points Claude to the plugin's config file:

```
~/.claude/plugins/config/claude-for-legal/litigation-legal/CLAUDE.md
```

That file supplies the case theory (the theory itself, the pivot fact, and key facts for and against) and names the eDiscovery platform in use. The pivot fact is the fact the case turns on.

**Clear the conflicts gate.** Claude is told to look for the matter slug in the matter log:

```
~/.claude/plugins/config/claude-for-legal/litigation-legal/matters/_log.yaml
```

The skill labels this gate "unbypassable." If the matter is absent, Claude is to refuse and route the user to `/litigation-legal:matter-intake`. Intake is the step that runs the conflicts check and writes the row that deposition-prep reads.

**Identify the witness.** Step 1 of the workflow records the witness's name, role and relationship to the case, then asks why the deposition is being taken and what is needed from this person. The answer connects to the case theory. When the witness can establish the pivot fact, the outline is centered on it.

**Gather the witness's documents.** Step 2 draws on the eDiscovery platform (Everlaw, Relativity or DISCO, if connected) for four groups of material:

- documents the witness authored
- documents sent to or from the witness
- documents that mention the witness by name
- calendar entries and meeting notes with the witness present

Claude is to arrange these by date and flag the "hot docs," meaning the ones that matter most for the theory.